**Q: I'm curious what goes into the judge's running summary during a `/math-proof:siege` run. Is there a required list, or is it freeform notes?**

A: There is a list. The plan brief of the math-proof plugin's siege skill tells the judge, the sub-agent directing the rounds, to record four things:

1. What has been established, citing the result file that showed it, for example `round2_q3`.
2. Promising partial progress.
3. Dead ends, and why each one is dead.
4. The open gaps that stand between the current state and the goal, which is the headline claim the run is trying to settle.

The brief also demands candor and gives its reason: "Be honest — an overclaimed summary poisons every later round."